An accountant at a podcast-transcript startup is rebuilding a cost estimate for a summarizer that ran on Claude Fable 5.1 at launch. Her spreadsheet has only two columns, input and output, and cannot represent the prompts that were stored and reused.

Prompt caching on the Claude API prices writing a prefix and reading it back separately, so the sheet needs five rates. Claude Fable 5.1's launch prices per million tokens were:

| Token type | Launch price |
| --- | --- |
| Input | $10 |
| 5-minute cache write | $12.50 |
| 1-hour cache write | $20 |
| Cache read | $0.25 |
| Output | $50 |

Anthropic computes cost in its own measurements from each response's `usage` fields, and she can do the same with these rates. The $0.25 read price belongs to Claude Fable 5.1; cache read prices differ by model.